**I put "never touch production" in our Claude Tag custom instructions. That locks Claude out of production, right?**

It doesn't. Custom instructions in Claude Tag (Claude in Slack) are standing guidance that Claude reads in every session within a scope, such as team conventions or where to file tickets. Each scope can carry its own: the **Slack** scope for all connected workspaces and channels, a workspace, or a single channel. Claude reads them ahead of the conversation, and they take priority in practice, but they are guidance and not an enforced guardrail. You shouldn't rely on a sentence like yours to block an action. Use access controls for anything Claude must be unable to do, and keep the instructions for describing how your team works.